**Writing a repeatable procedure for Claude Code**

Deploying an application, making a commit and generating code are actions with a defined sequence of steps. In Claude Code you can write that sequence into a skill's `SKILL.md` file so that Claude follows it. People often prefer to trigger such actions directly with `/skill-name` and not have Claude decide when they run. Step-by-step instructions of this kind are known as task content, as opposed to reference content, which supplies knowledge such as style guides.